**Why an entry's setting had no effect on a streamed Claude retry**

If a streamed retry in TypeScript, C#, Java, or Ruby switches model but ignores a setting such as `output_config` from your fallback list, that is expected. Those four Claude SDKs take just two fields from a fallback entry while streaming: `model` and `speed`. Every field takes effect in Python, Go, and PHP. The split is part of the beta client-side refusal fallback middleware, which retries refused requests on the models that you list.